ID prefixes help when reading a sample Anthropic federation rule that gives GitHub Actions runs Claude API access through Workload Identity Federation. An ID beginning `fdis_` goes in `issuer_id`. One beginning `wrkspc_` goes in `workspace_id`. One beginning `svac_` goes in `service_account_id`, inside `"target": {"type": "service_account", "service_account_id": "svac_..."}`. The sample's remaining values are `workspace:developer` for `oauth_scope`, `600` for `token_lifetime_seconds` and `gha-main` for `name`. All of these fields sit next to the rule's `match` object.